**Q: First call to Claude on Bedrock, Python. Got `NoCredentialsError`. Why?**

Your AWS credentials aren't set up yet. The Bedrock Runtime client, the boto3 object that connects your Python code to Amazon Bedrock, signs every request with your AWS credentials. Without them, your first request stops with `NoCredentialsError`.

Set the credentials up before you start making requests. Install the AWS CLI, then run:

```
aws configure
```

That command is one option, and the AWS guide to CLI credentials describes others you can use in its place. Once credentials are available, create the client and send your request again:

```python
import boto3

client = boto3.client("bedrock-runtime", region_name="us-west-2")
```